A support writer is drafting help text about Claude agents in Notion and wonders whether everyday users notice the outside system behind the agent. They don't, according to Notion product manager Eric Liu. In Notion's External Agents feature, the session streams from Claude Managed Agents, Anthropic's suite of APIs for building and deploying agents, into Notion's client, and users don't know that any of this is happening. What they see is Claude writing files, writing Notion pages, updating things and commenting, doing everything that teammates and other agents can do. The writer can therefore describe the feature through those visible actions in the workspace, because the streaming between Managed Agents and Notion stays out of the user's view.